**Which consumer rights does the legal plugin's compliance-check skill list for CCPA/CPRA, and which ones came with the CPRA?**

The `compliance-check` skill in Anthropic's Legal Productivity Plugin lists five rights under the CCPA/CPRA (California Consumer Privacy Act / California Privacy Rights Act). Three carry no CPRA label: the right to know what personal information is collected, used and shared, the right to delete it, and the right to opt out of its sale or sharing. Two are marked as CPRA additions: the right to correct inaccurate personal information, and the right to limit use of sensitive personal information to specific purposes. The skill also lists non-discrimination, meaning that businesses cannot discriminate against consumers who exercise their rights. It does not provide legal advice.